A mobile developer has deployed the shopping agent from Anthropic's commerce-agents repository to Managed Agents (beta) and has its id in hand. Now she needs to start an actual conversation with it.

A session needs two more things: an environment, and a vault holding the MCP server's credential. She does not name the credential in the request, because the platform matches the vault entry to the manifest's server by URL. She creates the session like this:

```bash
H=(-H "content-type: application/json" -H "x-api-key: $ANTHROPIC_API_KEY"
   -H "anthropic-version: 2023-06-01" -H "anthropic-beta: managed-agents-2026-04-01")
curl -sS https://api.anthropic.com/v1/sessions "${H[@]}" -d '{"agent": "<AGENT_ID>",
  "environment_id": "<ENVIRONMENT_ID>", "vault_ids": ["<VAULT_ID>"]}'
```

From then on, her app posts `user.message` events to the session and reads its event stream for the agent's replies.